For adaptive thinking, Claude Platform on AWS lists Claude Fable 5.2, 5.1, and 5, Claude Opus 5.6, 5.5, 5, 4.8, 4.7, and 4.6, Claude Sonnet 5.6, 5.5, 5, and 4.6, and Claude Haiku 5.5. Adaptive thinking is the mode in which Claude determines for each request whether to think and for how long. The same models apply to the Messages API and to Managed Agents, and no Claude Mythos model is among them.